A subscription business owner wants a head count for each pricing plan. He selects the plan name alongside a count, runs the query, and is told that the plan column cannot appear there the way he wrote it.

He has hit a GROUP BY error. According to the `sql-queries` skill in Anthropic's Data Analyst plugin (`anthropics/knowledge-work-plugins`), all non-aggregated columns must be in the GROUP BY clause. An aggregated column is one wrapped in a function such as `COUNT`, `AVG` or `SUM`, which collapses many rows into one value. The plan name has no such wrapper, so it has to be listed:

```sql
SELECT
    plan_type,
    COUNT(*) as user_count,
    SUM(total_revenue) as total_revenue
FROM user_metrics
GROUP BY plan_type
```

The skill attaches one exception to this rule for Claude to keep in mind: BigQuery allows grouping by alias.